Because a session is a stateful resource whose transcript stays in place until its owner deletes it, the product built on those sessions, Claude Managed Agents, falls outside zero data retention (ZDR) eligibility. Only self-hosted Managed Agents under Legacy ZDR is exempt from that rule. Availability spans four platforms, all of them in beta: Claude Models on Google Cloud (Anthropic managed), Claude Platform on AWS, Amazon Bedrock and the Claude API.